Jonas prints Claude's reply live in his note-taking tool and then logs the complete message. All of the logging code has piled up inside the indented `async with` block, because he assumed that nothing is available once the block ends.

In the Anthropic Python SDK, `await stream.get_final_message()` also works outside the `client.messages.stream()` context manager. One condition applies: the entire stream must have been consumed inside the context manager.

```python
async with client.messages.stream(
    max_tokens=1024,
    messages=[{"role": "user", "content": "Say hello there!"}],
    model="claude-sonnet-5-6",
) as stream:
    async for event in stream:
        if event.type == "text":
            print(event.text, end="", flush=True)

accumulated = await stream.get_final_message()
print("accumulated message: ", accumulated.to_json())
```

The loop above reads every event before the block closes, so the condition holds. A loop that leaves early hasn't consumed the whole stream and doesn't meet it.